# Failure walkthrough: an overload arrives while tests are running

Consider a Python agent that uses async tools on the Claude Messages API. With this feature, a slow call is first answered with `"status": "running"` and gets its final `tool_result` later. A test run is in progress when the API is briefly overloaded. Four choices in the code decide how much damage follows.

**Retries.** A client built with `anthropic.Anthropic()` retries twice, the SDK default, and a short overload can then end the loop mid-run. Anthropic's example uses `anthropic.Anthropic(max_retries=10)` for this reason. If the last retry fails too, the loop still ends.

**Cleanup.** A `finally` block should leave every call with a final result. Here `take_finished(0)` gathers calls that are already done, `running` and `packages` are dicts keyed by `tool_use` id, and `add_results` writes results into `messages`:

```python
finally:
    unsent = take_finished(0)
    for tool_use_id in running:
        content = f"{packages[tool_use_id]}: This tool call was stopped before it finished. Its outcome is unknown."
        unsent.append({"type": "tool_result", "tool_use_id": tool_use_id, "content": content, "status": "failed"})
    running.clear()
    packages.clear()
    stop.set()
    executor.shutdown(wait=False, cancel_futures=True)
    if unsent:
        add_results(unsent)
```

Nothing is sent to the API here. These results count when the conversation is submitted again, so persist `messages` after a failed loop as well.

**Stoppable work.** `stop` is a `threading.Event`. The test run has to watch it and halt when it is set, taking its child processes down too. It also needs a time limit of its own so that the call ends in every case.

**Order of writes.** An error can also strike during a hold, while the application delays its answer to Claude's `wait` call. If the response was appended before the hold, the saved conversation contains an unanswered call. Append a response with tool calls only once the hold has ended and its results are in hand.